Spotting a repeated pattern of excess in replies, for instance explanations that go further than needed, gives a developer something concrete to address in the prompt. Claude Opus 4.8 can be steered away from such patterns with added instructions. Showing how Claude can communicate at the desired brevity, which is the positive-example approach, tends to beat both prohibitions and examples of unwanted output.